**Three hyphenated tool names, plus workspace and agent tools**

Three tool names in one Claude marketplace listing are spelled with hyphens: `create-sequence`, `get-timeline-items` and `create-timeline-item`. Alongside them are underscore-named tools that deal with workspaces (`create_workspace` and `list_workspaces`), folders (`create_folder`), moving objects (`move_object`) and agents (`manage_agent`). The listing in question is monday.com's, and these tools are part of the monday.com connector.